# Side by Side: SDK Call Versus Raw HTTP When Joining Claude API Spans to a Python Trace

Two mechanisms attach Claude API spans to an OpenTelemetry trace that your Python application already owns. Which one applies is decided by the client that sends the request.

| | Anthropic Python SDK | Raw HTTP or another client |
|---|---|---|
| What you do | Call the SDK from inside your own span | Inject the active span's trace context into the request headers |
| Key API | `tracer.start_as_current_span(...)` | `TraceContextTextMapPropagator().inject(headers)` |
| Imported from | `opentelemetry` (`trace`) | `opentelemetry.trace.propagation.tracecontext` |

**With the SDK.** Placement does the work. Below, `client` is an `Anthropic` client and `session` is an existing session object. The call belongs to the SDK's beta namespace and sends one user message event to the session:

```python
from opentelemetry import trace

tracer = trace.get_tracer("my-service")

with tracer.start_as_current_span("summarize_issues"):
    client.beta.sessions.events.send(
        session.id,
        events=[{"type": "user.message", "content": [{"type": "text", "text": "Summarize the open issues"}]}],
    )
```

**Without the SDK.** You assemble the headers yourself. Three go in by hand: `x-api-key`, taken from the `ANTHROPIC_API_KEY` environment variable, `anthropic-version` set to `2026-10-21`, and `content-type` set to `application/json`. The fourth, `traceparent`, is written by the propagator and identifies the active span:

```python
import os

from opentelemetry.trace.propagation.tracecontext import TraceContextTextMapPropagator

headers = {
    "x-api-key": os.environ["ANTHROPIC_API_KEY"],
    "anthropic-version": "2026-10-21",
    "content-type": "application/json",
}
TraceContextTextMapPropagator().inject(headers)
```

Since `inject` uses the active span, run it while the span you want to link is the current one, and then send `headers` with the HTTP request.